An operator at an online grocery wrote a setup script for the company's agent server and reran it on every deployment. After one rerun, the order gateway started refusing the tokens that the servers sent.

The script repeated work that belongs to initial setup. For agent identity on a self-hosted Claude Managed Agents server, the signing key is the private key that signs tokens naming each agent. It is created at the top of the extracted archive:

```bash
mkdir -m 700 agent-identity
openssl genpkey -algorithm RSA -pkeyopt rsa_keygen_bits:2048 -out agent-identity/signing-key.pem
```

Repeating this key creation and the public key export (`cma-server export-issuer`) can overwrite the key and publish another one. Receivers, the MCP servers or gateways that check tokens, then refuse your servers' tokens. The operator should take both steps out of the script that runs on every deployment.